Calls to Claude Opus 5.6 succeed when a concert-program writer uses the `global` location, yet the same code gets a 403 error mentioning `requires data sharing` after the developer switches to `us`. Only `global` was ever configured.

On Claude Models on Google Cloud (Google managed), data sharing is turned on one location at a time. It gives Anthropic access to your prompts to the model and its responses. For `us`, send another `setPublisherModelConfig` request for `claude-opus-5-6` with two fields:

* `publisherModelConfig.dataSharingEnabledProvider` set to `ANTHROPIC`
* `updateMask` set to `dataSharingEnabledProvider`

The second field protects what is already configured. When `updateMask` is missing, the request replaces your other settings for the model, and logging is one example. Repeat the request for every further location that the app uses.